`metadata` is a reserved extension map in the Inference hooks prompt frame, the JSON body a Claude Enterprise organization's AI security server receives before inference. Its keys and values are both strings, and today it is sent empty:

```json
"metadata": {}
```

A server should require nothing from this field. It should keep working when `metadata` is missing, when it is present, and when keys show up in it.